Pasting a new connector's address into a browser tab is a common way to check a service, but it isn't a valid check when the service is a private Model Context Protocol (MCP) server connected to claude.ai through a Claude Enterprise MCP tunnel. The same goes for a `curl` command in a terminal. Run the test from Claude. The reason lies in the tunnel domain, a name like `abc123.tunnel.anthropic.com`, which takes requests from Claude and from no one else.